Blocking live artifacts (interactive pages saved on the device) from calling users' connectors in Claude Desktop on third-party (3P) has a side effect: from version 20.10192.0, users also lose the ability to send designs to other apps. The setting is `artifactsConnectorsEnabled` with the value `false`. To keep the pages from asking Claude, an administrator gives `artifactsClaudeEnabled` the same value. Both keys need version 19.9903.0 or newer. Turning live artifacts off altogether takes a `false` value for `liveArtifactsEnabled`.